**`BetaAssistantMessageParam` as a history entry (C#, beta)**

`BetaAssistantMessageParam` carries Claude's earlier reply in the message list of a later beta request made with the Anthropic C# SDK. Its `Content` is filled from the `BetaMessage` by wrapping the `Json` of every response block in a `BetaContentBlockParam`. Wrapping is needed because response blocks cannot be assigned to the param type. It also leaves thinking blocks and compaction blocks intact.

```csharp
using System.Linq;
using Anthropic.Models.Beta.Messages;

BetaMessage resp = await client.Beta.Messages.Create(betaParams);
messages.Add(new BetaAssistantMessageParam { Content = resp.Content.Select(b => new BetaContentBlockParam(b.Json)).ToList() });
```